**Finding the account, bucket name and region of an External Storage**

To learn which AWS account, bucket and region an External Storage points to, call the Claude API's beta Get External Storage endpoint and read the nested provider details. Anthropic's example shows account `111122223333`, bucket `acme-safety-retention`, region `us-east-1` and provider type `aws`:

```json
"provider_config": {
  "account_id": "111122223333",
  "bucket_name": "acme-safety-retention",
  "region": "us-east-1",
  "type": "aws"
}
```

The field of the `BetaExternalStorage` object that groups these values is `provider_config`.